**Q: I assumed the React Native skill in the Zoom plugin for Claude was one that users invoke directly. Is it?**

No. In the partner-built Zoom plugin (anthropics/knowledge-work-plugins), the `zoom-meeting-sdk-react-native` skill is marked `user-invocable: false`. Its front matter lists six trigger phrases:

```yaml
name: zoom-meeting-sdk-react-native
user-invocable: false
triggers:
  - react native meeting sdk
  - zoom react native
  - meetingsdk-react-native
  - join meeting in react native
  - start meeting with zak
  - zoom mobile sdk wrapper
```

The phrases include part of the package name (`@zoom/meetingsdk-react-native`), the join flow, and the host start flow that uses a ZAK, the token passed as `zoomAccessToken`. The plugin's README separately lists explicit slash workflows such as `/start` and `/build-zoom-meeting-app`.